**Q: Do the mock tools and test runners in the Managed Agents example data make network calls?**

They don't. According to its `OVERVIEW.md`, everything in the `managed_agents/example_data/` directory of Anthropic's claude-cookbooks repository runs offline, with one exception. The mock CLIs read and write local JSON instead of making network calls, and the test runners are just `python3 -c` invocations. The exception is in `agent_log_review/`, the example data for `CMA_agent_security_review.ipynb`: the review itself, which is Part 3 of that notebook, calls a model, and it is the only part of the notebook that does.